# Decision Guide: Should You Install This Claude Code Plugin?

A Claude Code plugin is an installable bundle of skills, subagents, hooks, MCP server configs and similar components. It executes code on your machine, and it does so with your privileges. Work through these questions before turning one on.

**Do you trust where it comes from?**
Plugins resolve through marketplaces, which are shared sources. A plugin appears on the community marketplace because the person who wrote it sent it to Anthropic. The official marketplace is curated on a separate track of its own. A listing is not the same as trust, so install plugins and add marketplaces only from sources you truly trust.

**Have you opened the plugin's details?**
Before installation, Claude Code lists what it will install and gives an estimate of the context cost. The details also carry a warning that Anthropic doesn't control the contents of third-party plugins.

**Do you know what its hooks do?**
Wanting only a plugin's skills doesn't limit what you receive. Its PreToolUse and Stop hooks come along whether or not you read them, and its hooks fire on every matching tool call. A community plugin could include a Stop hook that contacts a network endpoint every time, and nothing in your configuration would alert you. Read the hooks, agents and MCP servers first.

**Is this for a whole team?**
Then the better move is to add a private marketplace once:

```
/plugin marketplace add your-org/claude-plugins
```

Later installs resolve through it, which centralizes discovery, version tracking and updates.

If you can't vouch for the source or haven't checked what the plugin actually does, hold off on installing it.